**Q: What does Claude report back at the end of the single-agent-loop-kit audit?**

Step 0 closes with a check-in that follows the layout in the skill's `SKILL.md`. Under the heading Found, Claude presents three things. The first is the verdict table, with one line per subagent and the single strongest piece of evidence for its verdict (a verdict is the audit's decision for an agent, such as `fold` or `keep`). The second is the verdicts it is least sure of. The third is a count of the open questions that only an owner can answer, with a note that they are in `PLAN.md`. The check-in in Anthropic's single-agent-loop-kit also has Recommend and Need parts.